**Tab left open over lunch, then the user clicked Allow**

*Someone started adding our connector with Continue with Claude, walked away at the permission screen, and approved an hour later. I figured we'd still send the authorization code and let Claude sort it out.*

Don't send it. Claude's authorization request lasts 30 minutes, and Claude refuses a redirect that comes more than 30 minutes after you saved the request. Ask the person to connect again from Claude instead.

This is why your server stores the current time alongside Claude's request: compare it before redirecting. The limit belongs to sign-up from a connector, which uses signing in with Claude, a beta service whose behavior can change.